**openshell-policy does not inject credentials**

The openshell-policy reference in anthropics/claude-quickstarts runs Claude Managed Agents tools in NVIDIA OpenShell sandboxes but leaves OpenShell's egress credential injection unused. Two pieces are not implemented: a dispatcher that attaches a provider per sandbox from the operator's secret store, so agents see only placeholders, and ceilings (signed limits on each kind of agent's network access) that say which credentials may bind to which hosts. Secrets should not go in a sandbox's environment or files. Whether `openshell-prover` models `credential_binding` remains to be checked, so a rule that sets it should be treated as unproved.